**`auth.environment_variable` in `anthropic_beta_vault_credential`**

`auth.environment_variable` is a nested read-only attribute of the `anthropic_beta_vault_credential` data source, which reads a vault credential in the Anthropic Terraform provider (public beta). It exposes three fields. `secret_name` is the name of the environment variable. `injection_location` describes where in the outbound request the secret value is substituted, and `networking` describes the outbound hosts that the secret value is substituted on.

```
auth.environment_variable
  injection_location (Attributes)
  networking         (Attributes)
  secret_name        (String)
```